# Token validation in the Claude Tag gateway sample

The Claude Tag documentation lists five checks that a gateway makes on an identity token. The sample in `anthropics/claude-tag-wif-gateway-sample` implements four of them in `gateway/auth.py` and `gateway/jwks.py`: signature, issuer, audience and expiry. The fifth, the subject check, belongs to a separate step. A token that fails any of the four is rejected with a generic 401.

The signature check accepts ES256 only. For each accepted issuer, the gateway reads the discovery document at `<issuer>/.well-known/openid-configuration`, finds the `jwks_uri` named there, and fetches the issuer's published keys (its JWKS) from that address. The token's `iss` claim selects the key set, so a key published by one issuer can never verify a token that names another. When a token carries a key id that the gateway does not know, the key cache refreshes once before the token is rejected. That single refresh absorbs key rotation and puts the documentation's troubleshooting advice into code.

The issuer check requires an exact match with one of the accepted issuers. By default the only accepted issuer is `https://identity.anthropic.com/agents`.

For the audience check, the token's `aud` claim must carry the value that the organization registered. On the wire this claim is a JSON array with one element, which is standard JWT. The sample therefore relies on the library's audience check instead of comparing raw claim text, as the documentation recommends.

Expiry is the strictest setting relative to the documentation. Tokens live 10 minutes, and the documentation allows up to 60 seconds of clock skew, but the sample grants none (`leeway=0` in `gateway/auth.py`). The gateway's clock must be kept synchronized.